A 403 status on a request to delete a Claude Tag Bundle Domain can come with any of four method-specific codes, so a client checks `error.details.error_code` in the response body to tell them apart. The possible values are `organization_level_scoped_api_key_required`, `compliance_configuration_restricted`, `claude_tag_writes_not_enabled` and `api_key_scope_missing`. All four belong to the beta Delete Bundle Domain method of the Claude API.